**Side by side: a customized client and an untraced client in the Anthropic Java SDK**

One Java process can hold several Claude API clients, and OpenTelemetry tracing can be configured on each through the builder's `openTelemetry` method. Consider an application with a main client whose calls should be traced and a second client for frequent background calls that the team prefers to keep out of its traces.

The main client receives an `OpenTelemetryOptions` value. It names a tracer provider, the OpenTelemetry object that produces spans, and sets the content mode for traces to `OpenTelemetryContentMode.CONTENT`:

```java
var envOptions = OpenTelemetryOptions.fromEnv();
var client = AnthropicOkHttpClient.builder()
    .fromEnv()
    .openTelemetry(envOptions.toBuilder()
        .tracerProvider(tracerProvider)
        .traces(envOptions.traces().toBuilder()
            .contentMode(OpenTelemetryContentMode.CONTENT)
            .build())
        .build())
    .build();
```

The background client receives a boolean instead, and `false` disables tracing for that client:

```java
var quietClient = AnthropicOkHttpClient.builder().fromEnv().openTelemetry(false).build();
```

| | `client` | `quietClient` |
|---|---|---|
| Argument to `openTelemetry` | options object | `false` |
| Tracing | uses `tracerProvider` | off |
| Content mode set in code | `CONTENT` | none |

Both builders call `fromEnv()`. That call matters for tracing configuration, since an Anthropic Java SDK client reads the OpenTelemetry environment variables only if it was built that way.